**Decision guide: which FDE App component fits the request**

FDE App is a Claude marketplace plugin that its listing describes as a Forward Deployed Engineer for a company. The guide below matches common situations to four of its components, using what the listing says each one does.

**The company has not been set up yet.** Choose start. This component sets up the company and takes in the first evidence, which can be a few sentences, a call transcript, SOPs (standard operating procedures) or an export. It then shows a first useful result.

**The goal is a picture of how the company really runs.** Choose map. It handles the company profile, the tools and data architecture, roles, workflows and step-by-step SOPs. Interview plans fall under map too, as does the intake of transcripts, documents and exports.

**There is a question about the company, or a decision to make.** Choose consult. It answers from the company's saved library and cites the document behind the answer. It also advises on decisions, and the listing says that it maps, plans and scopes changes.

**It is unclear what the plugin can do or what comes next.** Choose help. It covers what FDE App can do and how to do a given thing with it. For next steps at this company, it relies on what the library holds and on the follow-ups due.

Transcripts and exports appear under both start and map. In start they serve as the first evidence at setup, while in map they are part of mapping operations.